Oluwaseun is automating spending caps for his startup's Claude Platform organization. His editor's autocomplete offers neither `create` nor `update` on the resource he found, and he suspects it is read-only.

It isn't. In the Anthropic Python SDK, `client.beta.organization.spend_limits` (beta) names its write method `set`, and no `create` or `update` method exists. With `client` as the SDK client, `params` as the request parameters and `spend_limit_id` identifying one limit:

```python
limits = client.beta.organization.spend_limits
limits.set(**params)             # BetaSpendLimit
limits.retrieve(spend_limit_id)  # BetaSpendLimit
limits.list(**params)            # SyncPageCursor[BetaSpendLimit]
limits.delete(spend_limit_id)    # SpendLimitDeleteResponse
```

`set` sends POST /v1/organizations/spend_limits, and `list` sends GET to that path. `retrieve` and `delete` address /v1/organizations/spend_limits/{spend_limit_id}, with GET and DELETE respectively. Oluwaseun writes a cap with `set`, reads it back with `retrieve` or `list`, and removes it with `delete`.